A developer debugging a Supabase project may need real-time logs, and one changing its schema may need a database migration created and applied, TypeScript types generated for that schema, or a development branch managed. Each of these can be requested from Claude in natural language commands by way of the Supabase connector in the Claude marketplace.